**Runs stuck after a top-up, with no cause in the event list**

A puzzling case in Claude Managed Agents (beta): the budget was raised, yet workflow runs remain paused, and the event list shows nothing that paused them. One explanation is an event sent while every thread was already held at the spend cap. Such an event is accepted, halts no thread and isn't listed, but it can pause open runs, and neither changing nor removing the budget brings those back. They need a `user.message` asking the agent to continue its runs. The unlisted event is `user.interrupt`.